**`<directory> is not a plugin or skill folder` when scaffolding evals**

An `evals/` directory created in a home directory, or at the top of a repository that keeps its plugin in a subdirectory, would be invisible to the plugin. Claude Code refuses to create one there and reports `<directory> is not a plugin or skill folder`. The message comes from `claude plugin eval init`, which writes wherever it is run. Rerun it from the plugin's root, identified by `.claude-plugin/plugin.json` or the skill's `SKILL.md`. For a deliberately different location, use the `--eval-dir` flag.